A manufacturer already tags its design documents in Microsoft Purview. The developer behind its upload-screening service wants to turn away files with certain tags when staff attach them on claude.ai, but he would rather not build parsers for every document format.

File checks, in beta for Claude Enterprise organizations as part of Inference hooks, support this label-only approach. Anthropic reads the file's sensitivity labels and sends them to the organization's AI security server in a request called a file frame. The frame includes the file's content only if the **Send file content** setting is on.

With **Send file content** off, his server receives metadata and labels without the file itself. It can check the Microsoft Purview sensitivity labels (MIP labels) and answer `allow` or `deny`. If the team later wants to inspect what is inside files, turning the setting on puts the whole file in the frame.